An agent refactoring a large repository over several hours will pass through more than one sandbox on Kubernetes or Docker Compose, and only part of its work carries across each switch. Background commands are not restarted, for instance, and `/tmp` files are lost. Instruct the agent to send out results step by step, by pushing to Git or uploading files, instead of waiting for the end. The reason is the 1-hour sandbox limit in self-hosted Claude Managed Agents.